An app built on the Zoom Video SDK for Web can choose a display surface for its share, include sound, and tune the share for video, all when sharing begins. The surface is picked with `displaySurface`, whose values are `'monitor'`, `'window'` and `'browser'`. System or tab audio is included through `audio: true`, and video content is optimized through `optimizedForSharedVideo: true`. These keys go in the object given as the second argument to `stream.startShareScreen`.

```javascript
await stream.startShareScreen(shareCanvas, {
  displaySurface: 'browser',
  audio: true,
  optimizedForSharedVideo: true,
});
```